**Minutes: planning meeting for reading Security posture through the Compliance API**

*Topic.* The team plans to pull data from Security posture, the claude.ai Organization settings page that compares Claude settings with Anthropic's recommended controls, and on which people save attestations (recorded statements about a control).

**1. Eligibility.** Omar listed the conditions: the organization is on Claude Enterprise, Security posture is available to it, and the parent organization has the Compliance API enabled. Then the Activity Feed records attestation activities and the results endpoint returns results, given a Compliance Access Key with the matching scope. He cautioned that the endpoint still returns 404 for some organizations that qualify.

**2. Storage at Anthropic.** Lena asked what Anthropic keeps. It keeps each control's latest attestation plus any comment saved with it. An organization's use of customer-managed encryption keys, zero data retention for Claude Code, or a HIPAA-ready Enterprise plan makes no exception to that.

**3. Feed lifetime.** Activities are retained for 6 years. Omar noted that deleting an organization leaves its attestation activities in the feed, while the keys belonging to that organization stop working.

**4. Reconciliation.** Wei proposed failing the nightly job whenever the endpoint differs from the page or the feed. The proposal was withdrawn, since the endpoint's response omits some controls and some attestations and differences are normal.

**5. Notice to attesters.** The data includes user IDs, email addresses, IP addresses, and user agents. These are personal data, and the team's copies will remain after a person's membership ends.

*Actions.* Lena tells everyone who attests before the first collection run. Omar confirms eligibility for each organization. Wei rewrites the reconciliation step to tolerate omitted controls and attestations.